No intro message appears when Claude joins a Slack channel of more than 100 members, a change made on October 14, 2026. A mistaken Slack message from Claude is fixed by an in-place edit carrying a brief "Edited" note, replacing the earlier strikethrough style. A canvas that Claude itself created in a channel can be deleted by asking Claude to do so. All three came to Claude in Slack, under Claude Tag, with the Claude Code 2.1.299 release.